**Worked example: following a break through GL Reconciler**

This example follows a month-end reconciliation using components of GL Reconciler, a plugin in the Claude marketplace. A reconciliation compares the general ledger with a subledger, and any row where the two disagree is a break. The capabilities described are those stated in the plugin's listing.

*Finding the breaks.* An accountant needs the ledger and subledger compared for the month that just closed. The gl-recon skill fits, because it accepts a period as well as a single trade date and is meant for daily or month-end reconciliation. Matching happens at the position or transaction level. The skill surfaces the breaks and assigns each one a classification by likely cause.

*Explaining one break.* A likely cause is an estimate, and the accountant wants to know exactly where one particular break came from. The break-trace skill answers that question by root-causing the break to its source transaction or posting. Starting from the break row, it follows the audit trail back to the originating entry on each side, then states what differs and why.

*Covering a trade date through to sign-off.* Suppose the accountant instead needs one trade date reconciled across asset classes, with the results sent on for approval. The component named gl-reconciler is described for that job. It reconciles general ledger to subledger, finds breaks, traces root cause, and routes the exception report for sign-off. Daily and month-end runs are its intended uses as well.